An engineer at a small software vendor has an idea for adding a capability to Anthropic's Computer Use Demo. It would pull in several outside libraries and show off her company's service. Before writing code, she wants to know how the maintainers would judge it.

The demo's CONTRIBUTING.md, in anthropics/claude-quickstarts, lists six criteria for assessing new features:

- adherence to coding standards
- ease of use as a reference implementation
- user experience
- applicability to a wide audience of developers
- minimization of third-party dependencies
- the feature does not promote a product or service

Her idea runs against the last two, because it adds dependencies and promotes a service. Feature additions are accepted at the maintainers' sole determination. Anyone who wants to discuss a new feature, or needs the policy clarified, is asked to open a GitHub issue, which she can do before building anything.